In self-hosted Claude Managed Agents, the text `cannot downgrade` is the signal that a redeploy (starting the previous release on the migrated database) has to be abandoned in favor of restoring a database backup. Where it appears depends on the platform. Kubernetes operators find it in the log of the server's migration job, and they wait for Helm to fail before turning to the restore:

```bash
kubectl -n cma-server logs job/$server-migrate
```

Here `$server` is the name of the server's Deployment. Docker Compose operators find the message in `docker compose logs` after the old stack fails to start.